Prompts for a genealogy site's record summarizer were tuned on `claude-opus-4-7`, and the team likes the results. They now want the summarizer to work through whole family archives autonomously, but worry that this forces a move to a newer model generation.

Claude Managed Agents, Anthropic's beta feature for autonomous agents, supports `claude-opus-4-7`. The 4-series models it supports are `claude-opus-4-8`, `claude-opus-4-7`, `claude-opus-4-6`, `claude-sonnet-4-6`, `claude-opus-4-5-20251101` and `claude-haiku-4-5-20251001`. The two 4.5 IDs end in a date, which is part of the ID. In the Python SDK, the ID goes in `model`:

```python
from anthropic import Anthropic

client = Anthropic()

agent = client.beta.agents.create(
    name="Record Summarizer",
    model="claude-opus-4-7",
    system="You summarize genealogy records.",
    tools=[
        {
            "type": "agent_toolset_20260401",
            "configs": [
                {"name": "web_search", "enabled": False},
                {"name": "web_fetch", "enabled": False},
            ],
        },
    ],
)
```